Designer Beatriz keeps a desktop folder of logos, color codes and layout templates that she attaches whenever Claude makes a one-pager. When she forgets a file, the result drifts off brand.

Her output depends on specific materials, which is a situation where Claude skills help. A skill packages examples, templates, domain knowledge or assets together so that quality stays consistent. A brand compliance skill for Beatriz would bundle the logo files, color codes, approved fonts and layout templates, and Claude would load it when she describes a related task.

The pattern extends to other fields. A technical documentation skill references notation guides and terminology standards and uses diagram templates. A legal contract skill checks standard terms and applies clause libraries and approval checklists. Skills need Code execution and file creation enabled, found in Settings > Capabilities on Free, Pro, Max and Ultra plans.